**If I add an MCP server to my Bedrock agent's Terraform config, I have to mention it in the tools list too, don't I?**

Yes. On the `anthropic_beta_bedrock_agent` resource of the Anthropic Terraform provider, `mcp_servers` lists the MCP servers that the Claude Managed Agents agent on Amazon Bedrock connects to. Each server in that list has to be referenced by an `mcp_toolset` entry in the `tools` argument. A server that no `mcp_toolset` refers to is rejected.

Two more constraints apply to the list: it holds at most 20 servers, and the names must be unique within it. The argument is optional, and a null value is treated as an empty array.